`flagged_messages:read` is the scope that an access token needs on Claude Platform to open flagged messages through the Safety Cases API, a beta part of Anthropic's Compliance API. The scope does not give general access to an organization's message history. A token that carries it can read a given message only when one of the organization's Safety Cases lists that message. A Safety Case is a case that Anthropic sends for the organization to investigate, and its `transcripts` field names the flagged messages involved.